One message containing only tool calls is the response that a Claude Code command for opening pull requests demands from Claude. The instructions state that Claude can call multiple tools in a single response, and they require the branch, commit, push and pull request steps to all happen in that one message. Using other tools, doing anything else and sending text besides those tool calls are each ruled out. This requirement is the fifth numbered item of commit-push-pr, the file `.claude/commands/commit-push-pr.md` in the anthropics/claude-code repository.